Message threads are on by default for most Claude Code users, according to Anthropic's changelog entry of November 2, 2026. The feature, which is in public beta, starts a thread with a first request that holds the full conversation. Later requests then send only the new messages and the ID of the previous response. The default covers most Claude Code users, which is a narrower group than all of them.